Telling a law clinic client what happened and what comes next can take just two lines, followed by the words "You don't need to do anything right now." The note then identifies the student as Law Student, Certified Legal Intern, names the supervising attorney, and lists the clinic's name, phone and hours:

```markdown
[Student name]
Law Student, Certified Legal Intern
Under the supervision of [Supervising Attorney]
[Clinic name] | [phone] | [hours]
```

That layout is the brief status update template, one of the letter types in the client-letter skill of the legal-clinic plugin in Anthropic's claude-for-legal repository. The sign-off is a generic form that should be conformed to the jurisdiction's student practice rule before sending.